Model Context Protocol (MCP) connector is the name of a beta Claude Platform feature that works inside the Messages API. It opens connections to remote MCP servers directly, which makes the tools on those servers available to Claude. A developer who uses it does not have to write or run a separate MCP client; the request to the Messages API describes the servers, and no additional client code is needed to reach them.